**Advisor, tool search and compaction: no leftover state**

The advisor tool (`advisor`) puts the advisor model's output in the API response and leaves nothing server-side afterward. The tool search tool (`tool_search`), which Anthropic runs, searches the request's tool definitions in memory per call and also stores nothing once the response is sent. Threshold compaction (`context_management`) returns server-side results that are round-tripped statelessly through the response. In the Claude Messages API, all three qualify for Legacy zero data retention (ZDR) and Enterprise Frontier Safeguards ZDR (beta), and none qualifies for HIPAA readiness.